**`-p` sessions and old subagent worktrees in Claude Code**

Sessions run with `claude -p` changed their worktree cleanup in Claude Code 2.1.359 (January 5, 2027). In an untrusted repository, they began leaving old subagent worktrees where they were in two cases: when the session moves into the repository with `cd`, and when it opens the repository without `project` or `local` in `--setting-sources`. If the repository is yours, trust it and cleanup resumes.